**The life of one scope: from claude.ai to an HTTP response**

Following a single scope, `delete:compliance_user_data`, shows how an Enterprise Admin API key behaves at each stage. This key is what a program sends to manage a Claude Enterprise organization, and its scopes are the permissions it holds.

**Planning.** The scope has to be on the list before the key exists. An Enterprise Admin API key keeps the scopes it was created with, and none can be added later.

**Creation.** In claude.ai, most keys are finished with a click on **Create**. A key that includes `delete:compliance_user_data` asks for one more click, on **Confirm and create key**.

**Storage.** claude.ai then displays the secret, which starts with `sk-ant-api01-`. That is the only time the whole value is visible, so it goes straight into a secrets manager.

**The request.** The program can present the key in either of two headers:

```
Authorization: Bearer <credential>
```

```
x-api-key: <credential>
```

The bearer form carries an Admin API key or an access token with the `org:admin` scope, so code written that way handles both kinds of credential. The `x-api-key` header is a second option for keys.

**The response.** Suppose the scope was left off during planning and the program calls an endpoint that needs it. The call fails with `403 Forbidden`, and the error message names the scopes that the endpoint accepts. Comparing that message with the key's scopes identifies what is missing. The remedy is a new key with the complete list: create it, switch the program over, check that calls succeed, and delete the old key.